A support desk closes tickets that an agent has resolved. Team leads like rereading old conversations for training, but a closed ticket should accept no more messages. The developer's first idea is to copy each transcript elsewhere and then erase the original.

Claude Managed Agents (beta) offers archiving for this case. Archiving a session prevents new events from being sent while preserving its history, and the session's status becomes `terminated`. In the Python SDK:

```python
client.beta.sessions.archive(session.id)
```

Deleting, with `client.beta.sessions.delete(session.id)`, is permanent. It removes the session's record, its events and its associated sandbox, leaving the leads nothing to reread there.

Resolved tickets should therefore be archived, with deletion kept for throwaway sessions such as test runs. Neither operation works on a `running` session: send a `user.interrupt` event by itself and wait for `idle` first.